**Self-test: Claude Managed Agents permission policies (beta)**

Permission policies (`auto`, `always_ask`, `always_allow`) control which tool calls an agent can run. Each call reports its outcome in `evaluated_permission`. Answer each item before reading the response.

**1. An `agent.custom_tool_use` event for `add_ticket_note` arrives with `evaluated_permission` equal to `allow`. Who writes the note?**
Your application. Custom tools execute in your code, so you run the tool and then send the custom tool result back to the session. No `user.tool_confirmation` is sent, because the API rejects a confirmation for a call that isn't `ask` with a 400 error.

**2. The next call arrives as `deny`. What does your application do, and what does the agent see?**
The application skips the call and writes no note. The agent is told of the denial through a tool result.

**3. You create an agent on Amazon Bedrock with an MCP toolset and specify no policy. Which one does it get?**
It gets `auto`, where the server allows, denies or asks about each call. If `auto` isn't available, it gets `always_ask`, where each call waits for approval. Bedrock applies the same rule to an agent toolset sent without a policy.

**4. The agent needs reusable expertise for a ticket-triage workflow. Is that a permission policy setting?**
No. That need fits Skills, which attach reusable, filesystem-based expertise to an agent for domain-specific workflows.

**5. You want a tool gone from the agent altogether. Which policy does that?**
None of them. A policy controls when an enabled tool runs, so disable the tool instead.